Ravi hoped to migrate gradually: bring up a few locked-down machines for Claude Code sessions and leave the older ones running until they aged out. His trial machine has already passed its check.

That plan leaves a gap. Any Claude Code self-hosted runner in an environment can take a session, so when Ravi switches to the egress rule for the self-hosted Agent Proxy (public beta), he must include each of the environment's runners and orchestrators that lacks the proxy's address. The egress rule limits what runners can reach on the network.

The order is fixed. He stops the orchestrator first, so it starts no more runners. Then he stops the existing runners. Doing so interrupts their sessions, which is worth telling his developers beforehand. Replacements must start only under the rule, after it has been applied.